**`My_Plugin` uses only allowed characters, so why does the validator still complain about the name?**

Two different rules are involved. Uppercase letters and underscores are legal in a Claude Code plugin id, but `claude plugin validate` separately warns `Plugin name "<name>" is not kebab-case`, shown under `plugins[N] plugin.json → name` when validating a marketplace. Kebab-case here means lowercase letters, digits, and hyphens.

Although it's a warning and not an error, the claude.ai marketplace sync requires that form, so the name matters if you rely on that sync. Rename `My_Plugin` to something like `my-plugin` and run the validator on the marketplace directory again.